**Q: Microsoft Foundry is Microsoft Foundry, isn't it? Why would hosting affect my Claude browser agent?**

Hosting decides which models you can use. For the browser and computer use toolsets in the Python and TypeScript SDKs, Microsoft Foundry (hosted on Anthropic) matches the Claude API with 14 models. Microsoft Foundry (hosted on Azure) lists seven: Claude Opus 5.5, 5 and 4.8, Claude Sonnet 5.6, 5.5 and 5, and Claude Haiku 5.5.

The Anthropic-hosted list includes those seven and adds Claude Opus 5.6, Claude Fable 5.2, 5.1 and 5, and Claude Mythos 5.2, 5.1 and 5. An agent on Claude Sonnet 5.6 is supported under either hosting, while one on Claude Mythos 5 needs the Anthropic-hosted option. Both hostings offer the toolsets in beta through the Messages API.